**Q: Why doesn't `cma-dispatcher` acknowledge a work item the instant the pod downloads it? There seems to be an extra write to Kubernetes first.**

A: That write is the handoff record. After a sandbox pod collects its item, `cma-dispatcher` (anthropics/anthropic-cli) records the pod's UID and its `worker` container's restart count on the session's claim. Writing it only after collection means a claim never shows a handoff that didn't take.

The ack to the CMA work queue waits for that record because an acked item never comes again. Suppose the ack went first and the dispatcher restarted with the claim unrecorded. The new process would judge the pod holding the session token to be stale and would suspend it in the middle of a turn.